**Two connectors here: one uses lazy authentication, the other has no auth at all. Which can use Enterprise Managed Auth?**

Only the first. Enterprise Managed Auth for Claude connectors works with lazy authentication, so that connector can add it once it meets the prerequisites. The feature doesn't apply to authless MCP servers, which rules out your second connector.

Enterprise Managed Auth, also called auto-connect and available on Claude Team and Enterprise plans, lets an organization skip the OAuth consent screen for each user. Claude presents a signed identity assertion to your authorization server and gets back an access token for your MCP server. Its prerequisites include an MCP server that implements MCP authorization, with Protected Resource Metadata discovery, and meets Claude's authentication requirements.